Chats and files that retention has already removed are out of the Compliance API's reach. For an organization whose eDiscovery horizon runs longer than its content-retention window, the remedy is to export chat and file content before that window expires. The window for chat, file and project content is not a fixed Anthropic figure: it follows the organization's claude.ai retention policy, unless a user deletes the content sooner.